**What's the big idea behind "Make MCP Stateless", and why should someone running servers care?**

The central decision of SEP-2575, the Model Context Protocol proposal created 2025-06-18, is to drop the mandatory initialization handshake so that stateless interaction becomes the default. It follows a "pay as you go" principle: simple stateless features come by default, and the overhead of stateful, long-lived connections appears only where it is actually needed. Making the simplest model the default lowers the barrier to entry and cuts implementation complexity for the most common use cases. For operators, any server instance can handle any request, which allows straightforward horizontal scaling and improves resilience. The SEP is a Final historical record, and the current MCP specification is authoritative.